**Q: I've got pages and pages of domain knowledge for a plugin skill. Should it all go in SKILL.md, written like a friendly guide for my team?**

No on both counts, according to Anthropic's create-cowork-plugin skill. Its implementation guidelines call for progressive disclosure: the SKILL.md body stays lean, under 3,000 words, and detailed content goes in the `references/` directory. The body is also not addressed to your team. Skill bodies are instructions for Claude, not messages to the user, so they are written as directives about what to do. The guidelines add a rule for the YAML frontmatter as well: its description must be in the third person and contain specific trigger phrases.